**Keeping web tools off without triggering a 400**

To make sure that an agent has no built-in web search or web fetch in Claude Managed Agents on Amazon Bedrock (beta), simply don't mention them, since both tools are unavailable there. Switching them off explicitly is a mistake. A request that names either tool gets a 400 error, even when the intent is to disable it. If you copied an agent definition from the Claude API, remove those entries from the agent toolset's `configs` field, known as `Configs` in C# and Go.